An invoice-parsing service needs Claude's answers to follow a fixed JSON shape. Its organization has legacy zero data retention (Legacy ZDR) for the Claude API, and the developer hesitates on seeing structured outputs labeled "Yes (qualified)" instead of a plain "Yes". He starts writing his own JSON repair code as a workaround.

The label gives him no reason to avoid the feature. Claude API features marked "Yes (qualified)" can be used under Legacy ZDR. The qualifier signals that a minimal, documented set of technical data is retained, and that set excludes prompts and Claude's outputs.

For structured outputs on `/v1/messages`, only the JSON schema is cached, for up to 24 hours since last use. Cache diagnostics carries the same label; it briefly retains a fingerprint of cryptographic hashes and token-count estimates.